Some Claude Code sessions at Ravi's game studio need a big machine and others need a small one. His startup script currently guesses.

The Claude Code self-hosted orchestrator (public beta, Team and Enterprise plans) can hand a session's `--metadata` label to the `spawn-runner` hook, the hook that starts runners. The flag is `--hook-label <label>=<values>`, and the hook receives the label as `CLAUDE_RUNNER_META_<LABEL>`. Allowed values are written as a list or a range, with one flag per label:

```
claude self-hosted-runner orchestrator --hooks-dir /etc/claude/hooks \
  --min-idle 0 --hook-label size=small,large --hook-label cpus=1..64
```

A spawn request carrying any other value blocks the session from spawning. Fixed-fleet runners ignore labels, so one of those can still take the session. Ravi must repeat the flags identically on every orchestrator replica. The feature requires `--min-idle 0` and Claude Code v2.1.328 or later.